**Q: If I hit Ctrl+C during an MCP Inspector load run, do I lose the results?**

Not on the first press. The first Ctrl+C, or a SIGTERM, stops new calls from starting and lets the calls already in flight finish. The Inspector then prints the summary of what completed, with `stoppedEarly.reason` set to `interrupted`, and exits `130`. The envelope's `code` is also `interrupted`.

An interrupted run doesn't check any threshold, so limits such as `--load-max-p99` or `--load-max-error-rate` give no verdict on it. A second Ctrl+C exits `130` immediately, so press it only once if you want the in-flight calls to finish and the summary to print.